**Why are the Claude Code managed settings values null in my feed?**

*I expected to diff the old and new Claude Code managed settings JSON from the activity feed, but both values come back null. Is this a bug?*

It is intended. Anthropic's Compliance API (`GET /v1/compliance/activities`) reports that the organization's Claude Code managed settings changed, but it doesn't return their contents. The entry has type `claude_code_managed_settings` in the `updates` array of a `ClaudeOrganizationSettingsUpdated` activity, and its `previous_value` and `current_value` are always null.

Three other fields give you something to track when they are present. `settings_uuid` identifies the settings, `previous_version` is the version number before the change, and `current_version` is the version number after it. All three are optional and nullable, so an entry may lack them. You can't build a content diff from this entry.